Zapia is BrainLogic's AI assistant for Latin American consumers, reached through messaging apps like WhatsApp, and customer support is among the jobs for which it uses Claude. Anthropic's case study says Claude enables Zapia to handle various customer service inquiries. Escalation to human agents remains part of the design, and it happens only when necessary.